Elena runs skills verification against an MCP (Model Context Protocol) server with the MCP Inspector. The shared server file sets limits for those runs, and she wants different limits for one session without changing the file for her teammates.

Two flags set the budget for a skills verification run. `--skill-catalog-max-skills <n>` caps the number of skills, and `--skill-catalog-max-bytes <n>` caps the bytes read. They override the file's `skillCatalogMaxSkills` and `skillCatalogMaxBytes` values respectively.

```bash
mcp-inspector --tui --config ./servers.json \
  --skill-catalog-max-skills 20 --skill-catalog-max-bytes 500000
```

The numbers here are Elena's own choices. Both flags exist only in the CLI and TUI clients, so the command has to begin with `--cli` or `--tui`. Without a mode flag, `mcp-inspector` starts the web client, which does not have them.